Encoding a PDF as base64 and placing it in a Messages API request is the only way to supply it to Claude on certain platforms. Model choice is unrestricted in that arrangement, since PDF support covers all models. Two platforms with these terms are Claude Models on Google Cloud (Google managed) and Amazon Bedrock (bedrock-runtime).